dump_funcs is the dispatch table at lines 135-141 of encoder.py in the Python library toml 0.10.2. In the run1-toml dogfood of Anthropic's code-migration-kit-with-claude-code, it was one item in the rationale for choosing encoder.py as the stress-test file, because it tested two mappings from Python to TypeScript: dict to object, and the function map.